An engineering manager at a logistics company is writing onboarding notes and needs to tell new hires what happens, in order, once they request a scored evaluation of their browser tests. The `testdino-audit` skill in the TestDino plugin gives Claude a preferred flow of five steps, used when someone explicitly asks for a TestDino audit of Playwright test code:

1. Call the `health` tool if `projectId`, the TestDino project identifier, is not known.
2. Fetch the audit context, a read-only call.
3. Review the local Playwright target using that context and write findings to a local markdown file, for example `TEST-AUDIT.md`.
4. Submit the completed report, which is a score plus a markdown report.
5. Browse or retrieve previously submitted audits.

The sequence matters because the review depends on the returned context, and the skill forbids writing findings before it arrives. The first step is conditional and is skipped when `projectId` is already known.